Everyone at a translation bureau is now supposed to have the glossary plugin as mandatory, yet the editors who tested it first remain on the trial's looser setting. The developer expected the stricter company-wide choice to win.

In the Plugins API for Claude Enterprise organizations, an installation setting controls who can use an organization-owned plugin, and it can be set for the whole organization or for one group. A group's setting replaces the organization-wide value for that group's members. It does not add to it. With the organization on `required` and the editors' group still on `available`, those editors stay on `available`.

The fix is to delete the leftover setting, passing the group's `rbac_group_` ID as `{target}`:

```
DELETE /v1/organizations/plugins/{plugin_id}/installation_settings/{target}
```

The group then follows the organization again. The call accepts an Enterprise Admin API key with the `write:plugins` scope.